While preparing a lecture on cloud AI services, a university instructor wants an example of a provider that lets customers decide in which part of the world a model handles their requests.

Claude in Microsoft Foundry, hosted on Azure, is such an example. According to Anthropic's changelog, customers can choose where inference is processed. Inference is the step in which the model takes a request and produces its answer. One of the choices is a US data zone, offered for teams with data residency requirements, meaning rules about the location in which their data is handled.

The instructor can add one distinction to the slide. The customer picks where inference is processed and Azure hosts the models, while Anthropic operates the inference and is the data processor.